After a usage-limit or rate-limit error causes runs in a Claude Code plugin eval suite to fail, the remedy is to run `claude plugin eval` again once the limit has reset. If the full suite would exceed the limit a second time, make the re-run smaller. Pass `--runs 1`, as in `claude plugin eval . --runs 1`, or narrow the suite to selected test cases with a `--case` filter.